**Four mistaken assumptions about signing up with Claude from a connector**

Signing in with Claude is a beta service. Its connector flow lets new users create an account with your product while adding your connector in Claude.

**"Once my code is deployed, users will see Continue with Claude."** They won't yet. The dialog box offering that option stays off for your listing until you test it with your listing and ask Anthropic to turn it on.

**"A user who signs in to my product with Claude has my connector."** Signing in to your product doesn't add the connector to Claude. Place a **Connect to Claude** button on the page that follows sign-in, and point it at your listing URL, with your listing's slug in place of `SLUG`:

```text
https://claude.ai/directory/connectors/SLUG
```

**"The `sub` belongs on whichever account the browser has open."** Your authorization server may treat a logged-in person as logged out, and that person may then sign in with Claude as someone else. In that situation, don't save the `sub` (the value that you use to look up an account) on the account that the browser was already logged in to. Choosing the account is up to you. Log the person in to the one you pick, and name it on your permission screen, the page where they allow Claude access.

**"If someone declines on my permission screen, I show my own error page."** A decline is reported back to Claude. Redirect to the `redirect_uri` from Claude's authorization request, with Claude's `state` and `error=access_denied`.